An engineering manager, Daniel, kept hearing that the project notes his team wrote for Claude were "probably fine". He wanted something more measurable than an impression, along with concrete suggestions about what was missing.

With the CLAUDE.md Management plugin, its audit skill `claude-md-improver` gives him both, in that order. After evaluating the repository's CLAUDE.md files, which hold Claude's project memory, the skill generates a detailed quality report with scores and grades. The evaluation uses the criteria of commands, architecture, gotchas and conciseness. Next, the skill proposes targeted additions based on the gaps it discovers, so the suggestions follow from what the audit found lacking. Daniel gets the report by saying "check if my CLAUDE.md is up to date". The plugin presents proposed changes as diffs and applies them only with his approval.